A crossword-clue generator began life on the Claude API and is now being licensed to a newspaper that works on Microsoft Foundry. Its developer has started writing a lookup function that translates the model's name for each host, expecting every cloud to spell Claude Opus 5 differently.

For this move no translation of the name is needed. The model ID `claude-opus-5` identifies Claude Opus 5 on five platforms:

- Claude API
- Claude Platform on AWS
- Microsoft Foundry
- Claude Models on Google Cloud (Google managed)
- Claude Models on Google Cloud (Anthropic managed)

The lookup can return `claude-opus-5` for all five. It needs special cases only if a later customer uses Amazon Bedrock, where the ID is `anthropic.claude-opus-5`, or Amazon Bedrock (bedrock-runtime), where it is `global.anthropic.claude-opus-5`.